`anthropic-version` is a request header that the Claude API's Delete Workspace Member endpoint accepts. Its type is string, and on this endpoint it is optional. Delete Workspace Member is the call that removes a user's membership in a workspace. Anthropic's curl example for the endpoint includes the header with the value `2026-10-21`:

```bash
-H 'anthropic-version: 2026-10-21'
```